Does a Java developer have to export an environment variable before calling the Claude API? Not necessarily. The Anthropic Java SDK's default client reads `ANTHROPIC_API_KEY` or `ANTHROPIC_AUTH_TOKEN` from the environment, but it can also authenticate with a sign-in profile. That profile comes from running `ant auth login`, and `AnthropicOkHttpClient.fromEnv()` is the call that resolves it, with no key written in the code.

```java
// Credentials: ANTHROPIC_API_KEY, ANTHROPIC_AUTH_TOKEN, or an `ant auth login` profile
AnthropicClient client = AnthropicOkHttpClient.fromEnv();
```